**What are these "digital twins" of leaders at Quantium? I've only seen the phrase mentioned in passing.**

They are AI versions of Quantium's leadership team, created to scale coaching throughout the organization. Anthropic's case study on Quantium's adoption of Claude describes how they are used: before team members present work to executives, the AI twins give them consistent, high-quality feedback. The case study names two benefits. Team members get help improving their work, and senior leaders at the data analytics and AI consulting company are able to scale their coaching.